**Is there a Contentful plugin for Claude? Our site content all lives in Contentful.**

Yes. Contentful MCP is a plugin listed in the Claude marketplace at claude.com/marketplace/plugins/contentful-mcp, and its tagline is "Manage your content from Claude." The listing page has an "Add to Claude" button. It also describes the Contentful Remote MCP App, the companion app that makes Contentful spaces accessible to AI agents for content management operations. That app has to be installed in a Contentful environment before the Remote MCP server can be used within that environment.